**`error.details.error_code` in Create Federation Rule responses**

`error.details.error_code` is the field of a Claude API response body that holds the endpoint-specific error code when a call to Create Federation Rule (`POST /v1/organizations/federation_rules`) fails with one. An example value is `sandbox_egress_restricted`, which is sent with HTTP status 403. These codes are not the only possible failures: like any other method of the Claude API, this endpoint, which creates rules binding external OIDC identities to Anthropic, can return the general HTTP errors too.